**Q: Can I get a confidence percentage on each answer in the tabular-review Google Sheet? I figured that was a standard column.**

It isn't, and the spec rules it out. The tabular-review skill in Anthropic's corporate-legal plugin applies the same prohibitions to its Google Sheets output as to its Excel output: no confidence percentages, no truncated quotes, and no merged cells in the data region. It also requires that the `_schema` sheet (column definitions) and the `_summary` sheet (counts, flagged columns and a verification reminder) always be written. What the grid shows is each cell's state through its fill color, such as light yellow for `unclear` or `needs_review`.